A graduate student spots a forum post offering a server address that supposedly lets Claude organize her reference library. The author is anonymous, and she is about to paste the address in.

In Claude, that address would become a custom connector, which links Claude by URL to a remote MCP (Model Context Protocol) server. Such a connector is unverified, and its tools can read, create, modify, or delete data and act on her behalf. Three precautions belong on her list before she connects:

- Connect only to servers run by trusted organizations. An anonymous post gives her no basis for that trust.
- Read the requested permission scopes carefully during authentication, since they show what access the server is asking for.
- Watch for unexpected changes in how the tools behave.

She should also keep prompt injection risks in mind, although Claude has built-in protections.